**Request compatibility of Claude Models on Google Cloud (Anthropic managed), with one limit**

Claude Models on Google Cloud (Anthropic managed) accepts the same request body as the Claude API and returns the same response. Streaming is unchanged, and so are the `anthropic-version` and `anthropic-beta` headers. Request size is the exception: Messages requests and Token Counting requests have a lower size limit here than on the Claude API. The base URL, authentication and workspace handling also differ, but those changes do not touch the body.